The `detect-breaking-changes` CI job has limits that the `CLAUDE.md` of `anthropic-sdk-typescript` spells out. Where CI runs it, the job misses most breaks in hand-written API, and it misses all changed defaults and all newly rejected inputs, so contributors have to call those out themselves. The file also explains one kind of failure: when a PR targets a branch other than the one for the next release and the job fails the same way on that branch, the break comes from that branch.